How much of the network an Anthropic Cloud environment can reach is set when the environment is created through the beta Claude API. Open access corresponds to the policy type `"unrestricted"`. Narrower access corresponds to the type `"limited"`, tuned with `allowed_hosts`, `allow_mcp_servers` and `allow_package_managers`. Either policy goes in the `networking` field of a config whose `type` is `"cloud"`, in the body of `POST /v1/environments`. The open form looks like this:

```json
{
  "name": "open-network",
  "config": {"type": "cloud", "networking": {"type": "unrestricted"}}
}
```